**Is my self-hosted Managed Agents server synced with my Anthropic account?**
*I expected it to pull down my vault credentials and skills on first boot, like a mirror.*

It isn't a mirror. A self-hosted Claude Managed Agents server has its own database and starts empty, and you can't import resources or past sessions from the hosted service. Create your agents, skills, vault credentials, and memory stores again on your server. The new copies have new IDs, so update every ID your client refers to. The separation runs the other way too: resources on your server don't appear in the Claude Console. To view them, open the console on your server.